**"Couldn't share the transcript." after a Claude Code survey. Session too long?**

Possibly, though length alone doesn't always cause it. A transcript upload from a survey prompt has to fit within 8 MiB. When a session is long, Claude Code progressively drops parts of the share to get it under that limit, so a reduced version may still go through.

The message has three causes:

- No reduced version of the transcript can be sent.
- A network or server error stopped the upload.
- Claude Code was saving a local archive instead of uploading and couldn't write it. Local archives are used on third-party providers, on Claude apps gateway sessions, and when no Anthropic credentials are available.